**I understood Access Transparency to log only things humans do. So a `cmek_preserve` event in our Compliance API Activity Feed means a person at Anthropic made that decision, right?**

Not necessarily. The human-only rule applies to `anthropic_access` events, which record views of your content by Anthropic personnel. A `cmek_preserve` event, which marks content preserved beyond the standard retention window, is written for either trigger: a human reviewer or an automated safety pipeline. Human review is the ordinary route to preservation, but the event exists to tell you that your content's retention state changed, no matter who or what changed it. Don't read the event type alone as evidence that a person initiated the preservation.